The coaching flags in the Common Room plugin's manager-report skill, used in 1:1 prep, have defined thresholds. Dormant means no action for 90+ days according to `lastActionedAt`, and the rep may have left the team. Active but not acting means page views in the window with 0 on every metric. Big drop means under half the rep's own average of the previous 4 weeks. Researching but not sending means sequence sends under a quarter of the rep's `contactsResearched`. Disqualifying a lot means `tasksDisqualified` is more than half of `tasksMarkedDone`.